To get an MP4 real estate listing video out of photos and video clips in Claude, a user can rely on a skill that supplies transitions, music, a title and smooth Ken Burns camera moves. For narration, the user provides either a recording of their own or a script pasted in, and that becomes the voiceover. The skill is named listing-video, and it ships as part of the Just Listed plugin.